**A 400 after handing agent history to a new tool runner**

An agent on Claude Sonnet 5.6 or Claude Opus 5.6, among other models, can hit a 400 after it changes its tool list or system prompt and passes the existing history along. The cause is in the history: reasoning produced under the old `system` or `tools`, held in `thinking` and `redacted_thinking` blocks, is no longer valid. Removing all blocks of both types before sending avoids the error, at the cost of the model not having that reasoning. The rule applies to the SDK's beta tool runner whenever its conversation continues across the change, such as onto a new message thread (beta).